# Scheduled deployments in Claude Managed Agents

A cron schedule is a rule that names the times at which a job should repeat, such as every night or once a week. On June 9, 2026, Anthropic announced that agents in Claude Managed Agents could be run on this kind of schedule through a feature called scheduled deployments. The feature was released in public beta and is listed for API accounts.

## What happens at each scheduled time

A scheduled deployment pairs a Claude Managed Agents agent with a cron schedule. The schedule "fires" whenever one of its times arrives. At that moment the agent starts a new session and completes its task. A weekly schedule therefore produces one new session each week, and a nightly schedule produces one each night.

Because the deployment starts the sessions itself, the developer has no scheduler to build or host. A scheduler here means the separate piece of software that would otherwise watch the clock and launch the agent at the right time.

## The kind of work it suits

Anthropic presents scheduled deployments as a tool for recurring work, and its June 9, 2026 announcement gives three examples:

| Example task | How often it runs |
|---|---|
| Data sync | Nightly |
| Compliance scan | Weekly |
| Digest | Daily |

All three tasks repeat at times known in advance, which is what a cron schedule expresses. For the daily digest, the schedule fires once a day, the agent opens a fresh session, and it finishes that day's digest without the developer launching it.